**I assume a Managed Agents session has its own Console page under the workspace path, the way an agent does. Is that right?**

Yes, with a caveat. For a session in Claude Managed Agents (CMA), the launch-your-agent skill's CMA API reference lists a link that follows the same pattern as the agent link:

```
…/workspaces/<workspace>/sessions/<SESSION_ID>
```

The reference marks the agent link as confirmed in use, but it doesn't give the session link that status. It says to confirm the session link on first click. If the link returns a 404, the fallback it names is the Console's sessions list.